**Decision guide: which file to open in the Agent SDK Kubernetes example**

The pod-per-session hosting example for the Claude Agent SDK lives under `claude_agent_sdk/hosting/kubernetes/` in Anthropic's claude-cookbooks repository. A gateway creates an agent pod for each session, and an egress proxy carries the pods' traffic to the Anthropic API. Match your question to a file.

**Is the question about gateway behavior?** Look in `gateway/`.
- Routing and reaping belong to `main.py`, the FastAPI app.
- Pod lifecycle and the standby pool are handled in `k8s.py`.
- The SSE relay is `proxy.py`.
- Dependencies and the image are described by `requirements.txt` and `Dockerfile`.

**Is it about the egress proxy?** Its directory, `egress-proxy/`, holds `nginx.conf` and a `Dockerfile`. For the proxy's certificate and the self-signed CA, use the top-level script `generate-certs.sh`.

**Is it about Kubernetes objects?** Open `manifests/`. The gateway's ServiceAccount, RBAC, Deployment and Service are all defined in `gateway.yaml`. The other four files are `namespace.yaml`, `redis.yaml`, `egress-proxy.yaml` and `network-policy.yaml`.

**Do you want to try the whole system on one machine?** The top-level `kind-quickstart.sh` runs it locally, end to end, on kind.

**Are you finished with that local cluster?** Run the remaining top-level script:

```bash
./teardown.sh
```

It does two things. It deletes the kind cluster with `kind delete cluster`, and it removes the `certs/` directory.